Saoirse scheduled a lunchtime dependency check on her laptop, walked away, and came back to find it hadn't run at noon. Her laptop had dozed off while idle.

Local scheduled tasks in Claude Code Desktop (Claude Desktop 1.1.5368 or later) run only while the desktop app is running and the computer is awake. When the computer sleeps through a scheduled time, that run is skipped, although Desktop starts one catch-up run for the most recently missed time when the machine wakes.

To prevent idle-sleep, Saoirse turns on **Keep computer awake**, found in **Settings > Desktop app** or **Settings > This computer > System**. The setting has a limit: closing the laptop lid still puts the computer to sleep. She therefore leaves the lid up and the app running over lunch. Work that must run with the computer off belongs in a cloud scheduled task.